**Decision guide: which form of fallback credit retry to send**

A fallback credit token (beta, header `fallback-credit-2026-07-01`) comes with a refusal on the Claude API and is redeemed on a retry to a fallback model. The retry has two forms. The plain form resends the original request body. The appended-assistant form adds the refusal's partial response as an assistant message, so that the fallback model continues it. Two questions about the refused request tell you which form is ruled out.

**Did server tools run before the refusal?** If so, the plain form is unavailable, and the API says:

```text
fallback_credit_token: this token must be redeemed by continuing the partial response (append the assistant content from the refusal)
```

Append the assistant content from the refusal and resend with the token.

**Did the request set `output_config.format`, or a `tool_choice` of `any` or `tool`?** Either setting excludes the appended form. The error begins `fallback_credit_token: the appended-assistant retry form is not available`. Resend the original body, leaving off the assistant message, to redeem the token.

**Are both answers yes?** One condition demands continuation and the other forbids it, so each form is rejected and the token can't be redeemed. Discard it. A retry without the token runs the server tools a second time and bills them again, so surface either that cost or the error to your caller.

An appended partial response can also be turned away with the error that the request body "does not match the original refused request". That happens when the added content doesn't match or isn't accepted. Keep the token, drop the assistant message, and resend.